The `create` command of `text_editor_code_execution` writes a file inside the sandbox of the Claude API's code execution tool. Claude supplies the location in `path` and the contents in `file_text`:

```json
{"command": "create", "path": "new_file.txt", "file_text": "Hello, World!"}
```

The tool answers with a `text_editor_code_execution_create_result`. That result has an `is_file_update` field indicating whether the file already existed, so a brand-new `new_file.txt` is reported with the value `false`.